**Q: My notes say that Claude Code's built-in `general-purpose` agent runs on its own short system prompt, different from the main one. Is that still accurate?**

Your notes describe the earlier behavior. Claude Code 2.1.359 (January 5, 2027) changed the built-in `general-purpose` agent to use Claude Code's main system prompt instead of a separate, shorter one.

From that release on, the `general-purpose` agent works from the main system prompt, and the shorter prompt in your notes is what it used before. The change named only the `general-purpose` agent. To see whether your installation includes it, run `claude --version` and check for 2.1.359 or later.